Receiving a normal reply does not prove that the Claude API saved your restarted message thread. After threshold compaction (beta, the `compact_20260112` edit) summarizes a thread, the request that begins the replacement thread might be served yet left unstored, and you find out when the next continue request returns 404. Message layout can cause this: an older message sits before the summary, or the final message is an `assistant` turn holding more than the summary. Lead with an `assistant` message carrying the `compaction` block, and if you add recent turns after it, finish with a `user` message.